**`AnthropicOkHttpClient.fromEnv()` belongs at startup, once**

`AnthropicOkHttpClient.fromEnv()` builds a Claude API client in the Anthropic Java SDK, and every client built this way has its own connection pool and thread pools. Those pools work more efficiently when requests share them, so an application should not create more than one client. Build it a single time and reuse it for every request.

```java
AnthropicClient client = AnthropicOkHttpClient.fromEnv();

Message first = client.messages().create(params);
Message second = client.messages().create(params);
```

Here `params` is a `MessageCreateParams` object.